`cost-optimize`, a subcommand of the `/claude-api` skill, is the guide to use when an application sends Claude API traffic that nobody waits on. The skill's `latency-optimize` subcommand aims to cut the time per completed task, which matters only when someone is waiting for the result. If `latency-optimize` finds that no one is waiting, it says so and points the developer to `cost-optimize` and to Batch Processing, the two options suited to that kind of workload.